**Q: Workspace assets in Zoom: it's the usual collection path plus an ID path, with PATCH for edits?**

That is how they work. The Zoom Rooms API inventory in the partner-built Zoom plugin (`rooms.md`, repository anthropics/knowledge-work-plugins) lists five asset operations under the Workspaces tag. On the collection path `/workspaces/assets`, GET returns all workspace assets (`Getallworkspaceassets`) and POST creates one (`AddaWorkspaceasset`). On `/workspaces/assets/{assetId}`, GET reads a single asset (`get_workspace_asset`), PATCH edits it (`PatchWorkspaceasset`) and DELETE removes it (`DeleteaWorkspaceasset`). The operation IDs don't follow one casing style, so copy them exactly as written. The base URL is `https://api.zoom.us/v2`.